**Why didn't rewinding restore a file that a shell command changed?**

*I thought Claude Code backed up my whole project at every step. Claude ran a Bash script that rewrote a config file, I rewound, and the file stayed changed.*

Checkpoints have a narrower scope than that. A Claude Code checkpoint is a restore point made each time you send a prompt that starts a turn, and the snapshots cover the files Claude edits. When a Bash command changes a file, rewinding reverses that change only if Claude had already touched the file with its file editing tools earlier in your conversation. If Claude never edited your config file with those tools, the script's changes remain after you rewind.